The Claude Team plan for scientists is presented by Anthropic with life-science and chemistry uses for Claude, stated without a model version. One is end-to-end analysis of molecular datasets such as scRNA, WGS, ATAC and MS-Spec, going from raw feature counts to biologically resolved results. Another is retrosynthesis, or planning a synthesis route backward from a target, run on a drawn structure or on SMILES, a text notation for molecules. Each route is reviewed for protecting-group strategy, selectivity and step order, ending in a path from in-stock materials.